**What do the gray, blue and red alert boxes mean?**

They show priority. In the email-agent demo (anthropics/claude-agent-sdk-demos, TypeScript), listeners are event-driven scripts that can notify the user, and the `ListenerNotification` component in `client/components/ListenerNotification.tsx` is specified to render those alerts. Gray marks low priority, blue marks normal and red marks high:

```typescript
const priorityColors = {
  low: "bg-gray-100 border-gray-300",
  normal: "bg-blue-100 border-blue-300",
  high: "bg-red-100 border-red-300"
};
```

Each box displays three pieces of text: the listener's name, the message, and the time. The time is converted to local format with `new Date(notification.timestamp).toLocaleTimeString()`. A handler that calls `context.notify` with `priority: "high"` produces a red box.